A university IT administrator manages five connected HTTP servers for staff who use Claude Desktop on third-party (3P). A lab asks her to allow files to go to just one of them. She knows four of the servers well but has not yet decided whether she trusts the fifth.

The two file transfer settings do not single out one server. `mcpFileUploadsEnabled`, which turns on sending files, and `mcpFileDownloadsEnabled`, which turns on saving returned files, each apply at once to every http server in `managedMcpServers`, the list of managed Model Context Protocol (MCP) servers. If she turns on sending for the lab, it is on for all five.

For that reason, Anthropic says that turning on either setting is only for setups where admins trust each of those servers. With the fifth server still in doubt, her setup does not meet that condition. Both settings are off by default.